**Getting `queued_command` messages replayed through the SDK**

An SDK developer who wanted `queued_command` attachment messages replayed gained that ability on January 23, 2026, when Claude Code 2.1.19 shipped. The behavior depended on having `replayUserMessages` enabled. With that option on, the attachment messages came back in the form of events, and those events were of the type `SDKUserMessageReplay`.